Who requested a piece of text, and which organization that person works for, are details left out of the mark on output from supported Claude models. The mark travels with the generated text while carrying no information on either the developer or the developer's organization. Its name is Anthropic's text watermark, and it covers supported models and platforms only.